**Lab exercise: question a PDF with Claude and Python**

*Aim.* Send one hosted PDF to `claude-opus-5-6` through the Messages API, inspect the reply, and then vary the inputs.

*Step 1.* Run this program. The user turn has a `document` block, which carries the PDF, and then a `text` block with the question.

```python
import anthropic

client = anthropic.Anthropic()
message = client.messages.create(
    model="claude-opus-5-6",
    max_tokens=1024,
    messages=[{
        "role": "user",
        "content": [
            {
                "type": "document",
                "source": {
                    "type": "url",
                    "url": "https://assets.anthropic.com/m/1cd9d098ac3e6467/original/Claude-3-Model-Card-October-Addendum.pdf",
                },
            },
            {"type": "text", "text": "Which evaluation results does this addendum report?"},
        ],
    }],
)
print(message.content)
```

*Step 2.* Locate the answer and the token counts. Claude's analysis comes back as text blocks in `content`, while `usage` holds `input_tokens` and `output_tokens`.

*Step 3.* Using a hosted PDF that contains a chart or table, ask about that element. PDF support covers pictures, charts and tables along with text. It depends on Claude's vision capabilities and shares the limitations of other vision tasks.

*Step 4.* Change `model` to `claude-haiku-5-5` or `claude-haiku-4-5-20251001`. Both are supported, as are all active models.

*Discussion.*

1. Why does this program use a URL source? The file is already hosted online, which is the case a URL suits, provided the platform supports that kind of source.
2. What changes for a PDF saved on a laptop? A local file, or any PDF without a URL, is sent as base64-encoded data.
3. Would a password-protected copy work? It would not, since Claude needs a standard PDF with no password or encryption.